Chatbase, at the time of Anthropic's case study, was streamlining its human-in-the-loop approach, in which people oversee the AI agents, through simple one-click confirmations. It was also developing more sophisticated ways to evaluate and optimize AI interactions through its collaboration with Anthropic. Founder Yasser Elsaid said of the reasoning, "You need humans for the human aspect."